A game studio is building an internal dashboard that shows which GitHub repositories its Slack assistant can edit and which it can only read. The developer has started writing a loop to fetch page after page of results.

That loop is unnecessary with the Claude Tag API (beta, Claude Enterprise organizations only). Its Get Bundle Repositories request returns both repository lists of a Claude Tag Bundle with no pagination: `repositories` is the write access list, and `read_only_repositories` is the read-only list.

Two rules help with the layout. Each list arrives sorted by Unicode code point, ignoring case. A repository with write access appears only in the write access list, so the dashboard can show two columns without removing writable repositories from the read-only one.